**Sending request headers with a plugin download**

Custom headers on a Claude Code marketplace entry take effect for one kind of plugin source only: `archive`. An entry with a `github`, `npm` or relative-path `source` gains nothing from them, which `claude plugin validate` points out as a Warning. When an archive entry obtains its headers from a helper, two things are checked. Missing `"strict": false` is an Error. A missing hash draws this Warning:

```text
Plugin "x" fetches its archive with a headersHelper but sets no sha256 pin
```

The entry fields involved are `headers`, `headersHelper` and `source.sha256`.